Pointing an agent in Claude Managed Agents (beta) at a skill takes two values: the kind of skill and its identifier. A pre-built skill pairs `anthropic` with a short name like `xlsx`; a skill authored in your workspace pairs `custom` with the `skill_*` ID from its creation. In the agent's `skills` array, these go in `type` and `skill_id`, the latter written `skillId` in Java, `skillID` in PHP, and `SkillID` in C# and Go. A Python entry for a custom skill:

```python
{
    "type": "custom",
    "skill_id": "skill_01AbCdEfGhIjKlMnOpQrStUv",
}
```